A team folding specialist subagents into one agent loop can keep its record of the work in a single document. That document starts with the audit date and the repo and commit audited, with "not a git repo" as the alternative entry. It then covers status, verdicts, prompt notes, evals, a worklist, changes, open questions for owners, and what was left as it is and why. Anthropic supplies this as a blank template titled "Single loop plan", found at `skill/templates/PLAN.md` in the single-agent-loop-kit repository on GitHub.